Finding the agent and environment IDs for the claude-quickstarts webhook demo means looking each one up by its declaring file. From the `cloudflare-worker` directory, `jq` extracts both:

```sh
lock=../webhook-demo/claude-lock.json
agent=$(jq -r '.resources["./agents/webhook-demo.md"].id' "$lock")
environment=$(jq -r '.resources["./environments/webhook-demo.yaml"].id' "$lock")
```

The environment value has the form `env_...`. A key for that environment is created in the Console by opening Environments, selecting the environment and choosing Keys. The lockfile queried for the IDs is `claude-lock.json`.